**Handling an unrecognized reason for a control's result**

Suppose a script tallies an organization's security controls from the Claude Compliance API security posture endpoint (`GET /v1/compliance/organizations/{organization_id}/security_posture`) and meets an explanatory value that it has never seen. That can happen, because new values may be added to the field that says why a control got its overall result. The field is `status`, and the correct fallback is to tally the control by its `rating`, the field that holds the overall result.